"Review PRs from External Contributors" is a workflow in the solutions guide for Claude Code Action (`docs/solutions.md` in the GitHub repository anthropics/claude-code-action). It applies stricter review criteria to external or new contributors. The workflow listens for `pull_request` events of type `opened` and `synchronize`, and an `if:` condition limits the job to authors whom GitHub marks as `FIRST_TIME_CONTRIBUTOR`. As written, it doesn't run Claude on pull requests from forks.

```yaml
name: External Contributor Review
on:
  pull_request:
    types: [opened, synchronize]

jobs:
  external-review:
    if: github.event.pull_request.author_association == 'FIRST_TIME_CONTRIBUTOR'
```